A developer at a freight brokerage wants Claude to key shipment details into an old desktop dispatch program that has no API. She has started writing JSON schemas for "click", "type" and "take a picture of the screen", the way she did for her custom lookup tools.

That work is unnecessary. The computer use tool on Claude Platform gives Claude screenshot, mouse and keyboard control of a desktop, and it is schema-less. Its input schema is built into Claude's model, so she does not supply one and cannot modify it. On a model that supports the toolset version, such as Claude Opus 5.5, a single entry in the Claude API request's `tools` array is enough:

```json
{ "type": "computer_toolset_20260801" }
```

That entry gives Claude 17 member tools, among them `screenshot`, `left_click` and `type`. Her effort belongs in the code that carries out those actions in her own environment.